Moving a Claude API application from Claude Opus 5 to Claude Opus 5.5, Claude Opus 5.6 or Claude Sonnet 5.6 lowers the default effort from `high` to `medium`. Thinking is always on for those three newer models and a thinking budget is rejected, so a developer who wants deeper or shallower thinking sets the `effort` key of `output_config`. To keep the level that Claude Opus 5 used by default, a Python request passes this argument:

```python
output_config={"effort": "high"}
```